**Delegation and approval in partner accounts of Claude for Small Business**

When Anthropic announced new workflows and integrations for Claude for Small Business, its plugin for the Claude Cowork desktop app, it published statements from integration partners. Several of them divide the work in the same way: the software prepares, and the owner decides. All descriptions below are the partners' claims.

Payroll is the most detailed case. According to the statement about Gusto, Claude for Small Business handles the prep in four parts. It confirms that cash is available to cover the run, pulls the hours, flags anything off, and stages the run. The statement then adds, "You still review and approve before any action is taken."

The Stripe statement makes a similar point about everyday finance. Owners can delegate tasks such as monitoring cash flow and following up on invoices "while staying in control of every decision." For meetings, the statement on Zoom and Bonsai assigns one role to each product: Zoom captures what was said, and Bonsai turns it into work that is ready for the owner's OK.

Other statements concentrate on records and organization. Xero's role is given as a real-time source of truth on the owner's numbers, available in the conversation. Expensify is credited with coding and matching transactions as they hit and with catching anything outside policy. The statement covering Jira, Confluence, Loom, and Trello says Claude and the Atlassian connector plan the week, track the campaign, and turn repeated tasks into workflows that owners need not rebuild.